**Q: I assumed the purchase price step in the merger-model skill stops at equity value, since that's what shareholders get paid. Is that all it shows?**

No, it continues to enterprise value and implied multiples. In the merger-model skill from Anthropic's anthropics/financial-services repository, the purchase price analysis table opens with the offer price per share and the premium to the current price, then shows equity value. The next row, "Plus: net debt assumed", is added to reach enterprise value (EV). The table closes with two implied multiples: EV / EBITDA and P/E, the price-to-earnings ratio. This analysis is Step 2 of the skill's workflow, after inputs are gathered.